Before handing a new analyst agent to her team, Grace wants proof that one particular conversation is bound to US model processing. Looking up the workspace's default only tells her what unpinned agents get today.

With Claude Managed Agents (beta), the check happens on the session. A session snapshots the agent's config when it is created, so the geography pin, `inference_geo`, is visible on `session.agent.model`. Reading it back confirms which geography that session's turns are bound to, independent of the current workspace default. In the Python SDK (`anthropic>=0.121.0`), with an existing agent and environment:

```python
import anthropic

client = anthropic.Anthropic()
session = client.beta.sessions.create(
    agent=agent_id,
    environment_id=env_id,
    title="Records question, US-pinned",
    betas=["managed-agents-2026-04-01"],
)
print("session pin:", session.agent.model.inference_geo)
```

For an agent pinned to US inference, the printed value is `us`.